**Q: A teammate just sent me a terraform plan for our Eksplane setup. Can Claude tell me what it would break before anyone applies it?**

The review-plan skill in the Eksplane plugin for Claude is meant for this kind of situation, and its listing names someone sharing a terraform plan as a case for using it. The skill reviews an Eksplane Terraform plan before it is applied. Its review covers three points: what the plan destroys or replaces, why it does so, and what that does to workloads and data. Plan review also appears among the things the plugin's read-only Eksplane MCP server provides.